**Q: I sell silver rings, and the "925" stamp matters in my ads. Will Seedance 2.0 R2V keep it readable while the ring moves?**

Not necessarily. The QuickDesign skill says that Seedance 2.0 Reference-to-Video has no obligation to preserve visible product text pixel-faithfully across motion, so fine print and engravings can drop. It lists brand wordmarks, hallmarks like "925", model numbers and care labels as examples. For ads where label fidelity matters, the skill gives three steps. First, make sure the source banana edit or the first-frame reference shows the text legibly. Second, mention the specific text by name in the prompt, which for you means "925". Third, check the rendered first and last frames.